**Claude Code at Deepgram was strictly a developer thing, right?**

No, staff outside engineering used Claude as well. Anthropic's case study on the voice AI company Deepgram reports that non-engineers stood up their own tools, ranging from ops reconciliations to MVP (minimum viable product) apps built in days. Recruiting is the department the study singles out by name: that team used Claude Code to deal with its surge of applicants. The study also says that non-coding work at Deepgram followed the same pattern as engineering work, with Slack messages being turned into Asana tickets or incident investigations.